A PHP tool for small wineries lets Claude analyze harvest figures with the code execution tool. After an SDK upgrade, an `if` branch that used to run is skipped every time, and nothing crashes:

```php
$tool = CodeExecutionTool20250825::with(allowedCallers: [AllowedCaller::DIRECT]);

if (in_array(AllowedCaller::DIRECT, $tool->allowedCallers, true)) {
    // no longer reached in v1
}
```

The cause is how v1 of the Claude API PHP SDK, the first version to use API version `2026-10-21`, stores enums. `AllowedCaller::DIRECT` is an enum case. When a case is passed to `with()` or to a setter such as `withAllowedCallers()`, v1 keeps the case's value. Earlier versions kept the case object exactly as it was passed.

The property now holds a value while the check looks for a case, so the comparison is false. No exception is thrown, which makes the break easy to miss. Comparing with `AllowedCaller::DIRECT->value` restores the branch.